Two handshakes exist in Zoom RTMS, one for signaling and one for media, and in each the client sends the request and the server sends the response. A signaling request is message type 1 and its response is type 2, while a media request is type 3 and its response is type 4. The Zoom plugin for Claude lists these in the `RTMS_MESSAGE_TYPE` enum as `SIGNALING_HAND_SHAKE_REQ`, `SIGNALING_HAND_SHAKE_RESP`, `DATA_HAND_SHAKE_REQ` and `DATA_HAND_SHAKE_RESP`, with the default value 0 named `UNDEFINED`.